CWC Makers is a plugin listed in the Claude marketplace. It handles onboarding for the Code-with-Claude Makers Cardputer, which is an M5Stack Cardputer-Adv device. The plugin does this work through a single command:

```
/maker-setup
```

The command is meant for a Cardputer-Adv that has just been plugged in, and one run covers the steps of the onboarding, from cloning the build-with-claude repo to installing the Claude Buddy app bundle.